**Skip WebFetch domain check for Claude Code in the terminal**

**Skip WebFetch domain check** is the setting an admin turns on to stop one part of Claude Code's own telemetry under the Enterprise Admin Console. Unless it is on, a Claude Code terminal session performs the WebFetch domain check, which sends each page's host name to `api.anthropic.com`. Error reports are a separate matter: a session under the organization's console settings sends none.